When a road closes, a school-bus routing assistant has Claude call a map-lookup function. The developer's loop copies only the function call into the history, adds the lookup's result, and sends the next request.

That loop leaves out something the Claude API requires. A request that returns tool results must contain every thinking block of the turn in progress. This covers `thinking` blocks, which hold Claude's reasoning, and `redacted_thinking` blocks, which hold encrypted data and no text.

The fix is to stop picking blocks. The whole `content` of the response goes into `messages` as one assistant message, with nothing changed, before the tool results are added. In Python:

```python
messages.append({"role": "assistant", "content": response.content})
```

This one line preserves the thinking blocks, their order, and the `tool_use` block that follows them.